Recording a project as "still present" after a refusal, or as "gone" after a failed lookup, can be wrong in the Claude Compliance API's new projects experience. Some of these projects are not returned by the API, which makes a 404 insufficient proof of deletion. In the opposite case, a delete that succeeded previously may be followed by a refusal on a later call. The two refusals that behave this way are the 403 lacking an error code and the 403 with `organization_compliance_restricted` in `error.details.error_code`.